**Adjusting the way an MCP Inspector CLI call runs**

Once a script has chosen what to invoke on an MCP server, a second set of MCP Inspector options governs how that invocation is carried out. These options exist in the CLI client alone. The set includes `--format`, `--output`, `--output-format`, `-q` (long form `--quiet`), `--connect-timeout`, `--strict`, `--verify`, `--require-digests`, `--app-info` and `--advertise-apps`. It also includes `--completion <shell>`, whose accepted shells are `fish`, `zsh` and `bash`.

```bash
mcp-inspector --cli --completion zsh
```